**`betaZodTool` in the Anthropic TypeScript SDK**

`betaZodTool` is a beta helper in the Anthropic TypeScript SDK that defines a runnable tool whose input schema is written in Zod. It takes a `name`, an `inputSchema`, a `description` and a `run` function, which receives the tool's `input`. In the example, `z` is Zod's schema builder, and `unit` defaults to `'fahrenheit'`.

```ts
import { betaZodTool } from '@anthropic-ai/sdk/helpers/beta/zod';

const weatherTool = betaZodTool({
  name: 'get_weather',
  inputSchema: z.object({
    location: z.string().describe('The city and state, e.g. San Francisco, CA'),
    unit: z.enum(['celsius', 'fahrenheit']).default('fahrenheit'),
  }),
  description: 'Get the current weather in a given location',
  run: async (input) => {
    return `The weather in ${input.location} is ${input.unit === 'celsius' ? '22°C' : '72°F'}`;
  },
});
```